**How AirOps keeps output on brand: three mechanisms**

Brand is one of three demands that AirOps CEO Alex Halliday places on great organic content, alongside performance and information gain. In his view most models miss the balance among them, struggling with either creativity or instruction adherence. Anthropic's case study on AirOps, a platform that helps marketing teams gain visibility in AI search, shows brand consistency being addressed at three levels.

**Model selection.** AirOps tests models against an internal quality framework that balances structure, accuracy, information gain and discoverability. Claude consistently came out highest on the dimensions most important to marketing content. Halliday said that Opus, whose version he did not specify, consistently outperformed on natural writing, instruction following and voice consistency across long-form content.

**Agent governance.** For its agents, AirOps added a governed environment on top of the Claude Agent SDK. It sets the brand and quality rules an agent follows, along with what the agent knows, how it plans, what it can act on via MCP, and how it coordinates with other agents and humans. Halliday explained the reasoning: "Prompts are portable. Any team can copy a good prompt. The harness that governs how agents operate, the brand context they draw from, and the decision history they accumulate? That provides compounding value to customers."

**Employee tooling.** A skill is a folder of instructions, scripts and resources that Claude can use for a specific task. AirOps built one for the whole organization that encompasses its full visual and web design system. With it, any team member can produce on-brand assets, slide decks and one-pagers with no design ticket. The AirOps MCP connector gives every employee direct access to brand voice and visual guidelines, product knowledge and knowledge base content during creation.